The developer of a language-tutoring app wants to mark by hand which parts of each Claude API request get reused between turns, and is looking for a layout that has been used in practice.

These markers are explicit cache breakpoints, part of prompt caching. A concrete example comes from the Claude API skill bundled with Claude Code. When the skill added caching to the code Anthropic used for its caching measurements, it set three breakpoints: one on the system block, one on the newest user turn, and one on the user turn before that.

That layout records what the skill chose for that particular codebase. The tutoring developer can use it as a reference, or have the skill work on the app's own code with this prompt in Claude Code:

```text
/claude-api add prompt caching to this integration
```